`ANTHROPIC_BASE_URL` and `--base-url` are the two ways to override the host in the Anthropic CLI (`ant`), the command-line client for the Claude API. The first is an environment variable and the second is a flag. The variable has an exception from `ant` 2.17.0: a request that includes `--profile <name>` ignores it. Naming the profile through `ANTHROPIC_PROFILE` leaves the variable in effect.